OpenTelemetry export in Claude Code sends telemetry to an organization's own backend. It is opt-in, requires explicit configuration, and is distinct from Anthropic's separate operational telemetry. By default, the exported metrics and events leave out raw file contents and code snippets. Events can include them after you set a variable such as `OTEL_LOG_TOOL_DETAILS` or `OTEL_LOG_RAW_API_BODIES`. Trace spans are a separate data path, where `OTEL_LOG_TOOL_CONTENT` is a variable to review.